A bookkeeper is setting up a routine in which Claude opens a client's supplier file and looks up current prices on the web. She wonders whether listing extra tools in the header would make it more capable, just in case.

It would not. The skill authoring reference in Anthropic's Small Business plugin explains that the `allowed-tools` field, part of the frontmatter at the top of a skill's `SKILL.md`, pre-approves tools and does not grant new ones. A skill should declare only what its steps use. Hers reads files and fetches pages, which this line covers:

```yaml
allowed-tools: Read, WebFetch
```

She should not add `Bash`. The reference says never to add it to a skill that does not run a shell command, and none of her steps run one.